**I run platform engineering and have looked at a few agent setups. My understanding is that Spotify wired its coding agent into existing tooling, including Backstage. Have I got that right?**

That's correct, and Backstage is one of two systems involved. Spotify plugged Honk, its background coding agent running on the Agent SDK, into Backstage, which is its software catalog, and also into Fleetshift, which is its migration platform. Niklas Gustavsson, Spotify's Chief Architect & VP of Engineering, covered both connections in his Code with Claude session, "Coding is no longer the constraint: scaling DevEx to teams and agents at Spotify."